# Self-check quiz: manual loops for the browser toolset

These questions cover running the beta browser toolset from the Anthropic Python or TypeScript SDK without the tool runner. Throughout, `browser` is the driver that operates the browser, and `call` is one of Claude's `tool_use` blocks for it.

**1. Which client method sends the request in the Python example, and with what arguments?**
The beta Messages API method, with the history seeded by the user message "Open example.com":

```python
response = client.beta.messages.create(
    model="claude-opus-5-6",
    max_tokens=1024,
    tools=[browser],
    messages=messages,
)
```

**2. Which lines run a call in Python and record whether it failed?**

```python
result = browser.tool_result(call)
failed = bool(result.get("is_error"))
results.append(result)
```

The flag starts each turn as `failed = False`, and these lines are reached only while it stays false.

**3. What does the loop do with a call once `failed` is true?**
It appends an error `tool_result` reading `Not executed: an earlier action in this turn failed.` and uses `continue` to move to the next call without running anything.

**4. Where do the Python annotations for `messages` and `results` come from?**

```python
from anthropic.types.beta import BetaMessageParam, BetaToolResultBlockParam
```

They are used as `list[BetaMessageParam]` and `list[BetaToolResultBlockParam]`.

**5. What are the TypeScript equivalents?**
The history is `Anthropic.Beta.BetaMessageParam[]` and the results are `Anthropic.Beta.BetaToolResultBlockParam[]`. The filter over `response.content` carries the guard `(block): block is Anthropic.Beta.BetaToolUseBlock`, which narrows the selected blocks to tool calls.

**6. Does the Python line in question 2 need `await`?**
No. Only the TypeScript version awaits: `const result = await browser.toolResult(call)`, followed by a test of `result.is_error === true`.